A slide-deck drafting tool sends requests hundreds of lines long, and after a confirmed loss of Claude's reasoning its developer wants a pointer to the part that changed. With preserved thinking on Claude API models such as Claude Mythos 5.1, editing earlier content invalidates later `thinking` blocks, and some responses carry a hint in the `anthropic-thinking-prefix-mismatch` header.

Its `pattern` field describes the shape of the edit, in the same words the request-diff script `prefix_diff.py` uses. Its `changed_validated` field gives the first changed path in the request. The replay probe prints both on its "why:" line:

```text
python3 shared/preserved-thinking-migration/drop_block_probe.py captures/ --yes --json probe.json
```

In `--stream` mode that line may be missing, because the header can be missed on streamed responses. The header is unpublished and may change or stop without notice, so both fields are hints only.